# The security posture response in the Claude Compliance API

The Claude Compliance API can report on an organization's security controls through a single read request:

```
GET /v1/compliance/organizations/{organization_id}/security_posture
```

This call gets the organization's security controls together with their current results. What comes back is a `SecurityPostureRetrieveResponse` object, which describes those controls and results as they stand at one moment.

Five fields make up the object:

| Field | Type | Meaning |
|---|---|---|
| `type` | `"security_posture"` | Always `security_posture` |
| `comments_status` | one of a set of string values | Whether attestation comments were read |
| `controls` | array of object | The organization's controls |
| `evaluated_at` | string, format date-time | The time at which every control was evaluated |
| `organization_id` | string | The organization's UUID |

Two of these fields place the results in context. The `organization_id` field says whose controls are being described, and it does so with the organization's UUID. The `evaluated_at` field says when, and it supplies one timestamp for the whole response. Since that date-time is the time at which every control was evaluated, all the results in a given response belong to the same moment.

The `type` field never varies. Any `SecurityPostureRetrieveResponse` carries the value `security_posture` there, whichever organization was requested and whenever the evaluation took place. The results themselves are found in `controls`, the array that holds the organization's controls, while `comments_status` reports separately on whether the attestation comments were read.